A museum cataloguer gives Claude a long job in a desktop collections program, shuts his laptop lid so the machine sleeps, and leaves for lunch. When he returns, the work hasn't progressed.

The job relied on computer use, the beta feature in Claude Cowork and Claude Code that lets Claude click and type on the screen (Pro, Max, and Ultra plans, macOS and Windows). Claude keeps working while a person steps away, but only while the desktop is active: the computer has to be on and awake, and the Claude Desktop app has to stay open. Next time he should leave the laptop awake with Claude Desktop running before heading out. If the job still falls short, its complexity may be the cause. Computer use handles many tasks well but may struggle with complex multi-step workflows, which sometimes need a second try.